**`PostToolUse`, `PostToolUseFailure`, and `PostToolBatch` on exit 2**

`PostToolUse` and `PostToolUseFailure` hooks in Claude Code can't block anything, because the tool has already run or already failed. If one exits with code 2, Claude Code just shows its stderr to Claude. `PostToolBatch` behaves differently despite the similar name: exit code 2 from that hook is blocking, and it stops the agentic loop before the next model call.